**Three questions an MCP tunnel operator may have after go-live**

How should this deployment be hardened? How are its credentials rotated? What is the response if a breach occurs? A team running the tunnel stack on Kubernetes, installed from the Anthropic Helm chart, can take all three questions to one place, because they match the three topics that Anthropic covers in its Security guide for MCP tunnels on Claude Platform: hardening, credential rotation, and breach response. The feature itself is in research preview, so access must be requested before trying it.